A mid-conversation system message adds an operator instruction to a Claude API request without breaking prompt caching. The top-level `system` block, with its `cache_control` breakpoint, stays byte-identical between requests, and the instruction is appended after the latest user message:

```json
"system": [{"type": "text", "text": "<stable core>", "cache_control": {"type": "ephemeral"}}],
"messages": [
  ...history,
  {"role": "user", "content": "..."},
  {"role": "system", "content": "Terse mode enabled - keep responses under 40 words."}
]
```

The layout needs no beta header. It does need a supporting model and platform, for instance Claude Haiku 5.5 on a platform that offers the feature, and it is unavailable on Claude Sonnet 5.